An elevator-servicing company wants an agent to go through its ticket tracker, close duplicate fault reports and reassign stale ones. No file or report comes out at the end, since the changes land in the tracker itself. The developer wonders how such a run should be started.

In Claude Managed Agents, a session is one run of an agent, and this one should be kicked off with a `user.message` event. That kickoff fits runs that change records in an outside system, such as tickets, rather than producing an artifact. The alternative, `user.define_outcome` with a rubric, is the default for jobs with a single deliverable, and a session gets only one of the two.

If the company later adds a chat assistant for technicians, or an agent that answers a stream of parts requests, those sessions also start with `user.message`.